**What kind of company is Tribe AI, and who does it sell to?**

Tribe AI is a software startup based in North America. Anthropic's customer case study on the company describes its business as building AI products and agents for some of the world's largest companies, with a focus on regulated industries. The industries named are financial services, healthcare, legal and insurance. Co-founder and CEO Jaclyn Rice Nelson put it in one sentence in the case study interview: "We build AI products for the largest companies in the world." So although Tribe is classed as a startup by size, its customers are very large enterprises.